**Path traversal protection in a memory handler**

Path traversal protection means that the client-side handler for the Claude API memory tool refuses every path located outside `/memories`, the directory prefix under which Claude's memory files live. It is a requirement, alongside implementing all of the memory commands. Anthropic's Go, PHP and Ruby examples do not show it: their in-memory stores are demonstrations that omit path validation. When you adapt one of them for production, add the check and swap the in-memory store for storage of your own.